# Anatomy of one reply message with Claude async tools

Consider an async tool loop on the Claude Messages API, built like Anthropic's Python tutorial program with `claude-opus-5-6`. The tests of the `api` package started earlier as a background call and have just finished. Suppose a response now arrives with three calls: `run_tests` for `web`, an undeclared tool named `lint`, and `wait`. The loop builds this single `user` message, shown with placeholder IDs:

```python
{"role": "user", "content": [
    {"type": "tool_result", "tool_use_id": "web_id",
     "content": "Started the tests of web. They are still running.",
     "status": "running"},
    {"type": "tool_result", "tool_use_id": "lint_id",
     "content": "Unknown tool: lint", "status": "failed"},
    {"type": "tool_result", "tool_use_id": "wait_id",
     "content": "A result arrived."},
    {"type": "tool_result", "tool_use_id": "api_id",
     "content": "api: 227 passed, 1 failed (test_login)"},
]}
```

**Timing.** The message goes out without delay. A `wait` call that shares a response with another tool isn't held, since a hold would postpone that tool's first result.

**The `lint` block.** The loop has no such tool, yet the call still gets an answer, marked `failed`.

**The `wait` block.** It's written after every new call has started. Here it says "A result arrived." because a *late result* (the final result of an earlier background call) is ready. With nothing ready and calls still running, the text is "No news. The wait ended after N seconds." Otherwise it is "No call is running." The order matters: the freshly started `web` run counts as a running call.

**The `api` block.** A late result that is ready rides in the same message as the answers to the new calls. The code places it last with `add_results([*first_results, *late_results])`.